Priya runs a two-person branding studio. Competent logos have become cheap to produce, and her partner argues that questions of voice and meaning are now a luxury: they should just ship faster.

Claude Academy's course "AI Fluency for creative work" teaches the reverse. Production constraints are the baseline costs of making work (Time, Effort and Resources). As those constraints fall, the course says, the dimensions of the Creative Value Lens become more important, not less. Those dimensions are Creative Expression, Human Connection and Distinctiveness. When baseline output is cheap, work is set apart by what it is for and by what makes it specific. Priya can bring this observation, which closes the course's video on the Production Lens, to her partner as a reason to examine each project's purpose and specificity.